**Where an agent's credentials live**

Priya builds an internal assistant on Claude's Managed Agents beta. Her agent needs credentials while it works, and so far she has kept them in a scratch file on her laptop, which she copies around whenever she starts a new run. She wants a place built for holding them.

The Claude API has an object for this job: the vault. In the Managed Agents beta, a vault stores credentials so that agents can use them during sessions. In the API, the object is called `BetaManagedAgentsVault`, and its `type` field reads `"vault"`. Each vault has an identifier, such as `vlt_011CZkZDLs7fYzm1hXNPeRjv`, along with a readable name and metadata.

If Priya later wants to change that name or metadata, she calls `POST /v1/vaults/{vault_id}`. The documented example sends the header `anthropic-beta: managed-agents-2026-04-01`, and the endpoint returns the vault object.